**Is my `budget_tokens` number out of range?**

*Claude API, adaptive thinking. Tried small values, tried big ones, same 400 each time. What range does it want?*

```text
thinking.adaptive.budget_tokens: Extra inputs are not permitted
```

No value will pass, because the field itself is the problem. Adaptive thinking takes no token budget, so the API treats `budget_tokens` as an extra input and rejects the request with a 400 `invalid_request_error`. Delete `budget_tokens` from the `thinking` object and set effort in its place. Effort is the setting you adjust with adaptive thinking: raise it for requests that need more reasoning, and lower it when you want thinking to cost less. Keep in mind that no effort level guarantees a thinking block in the response.